A bootcamp instructor is setting up a plugin catalog for next term's students. So far the file has little more than a name, and he wants to check the skeleton before adding anything. He runs the Claude Code validator from the marketplace directory:

```shell
claude plugin validate .
```

Two messages come back, and both are warnings rather than errors. `Marketplace has no plugins defined` means that `plugins` holds no entry, and adding at least one clears it. `No marketplace description provided` means that the marketplace file lacks a `description` at its top level, so he adds that field there. Both are expected for a file this unfinished. The file being checked is `.claude-plugin/marketplace.json`, and he can rerun the command after each change.